A `CLAUDE_SDK_AGENT_IN_PROCESS_SERVER` warning from TypeScript Agent SDK v0.3.327 or later means that a server object from `createSdkMcpServer()` was placed on a subagent's definition, where the SDK ignored it. The fix is to move that object to the `mcpServers` field of `Options`. The similarly named field that received it by mistake is `mcpServers` on `AgentDefinition`, the subagent configuration type, which lists that agent's MCP servers as `AgentMcpServerSpec` entries. Referring to a configured server by name, here one called `tickets`, is a valid use:

```typescript
const agent: AgentDefinition = {
  description: "Use for ticket lookups",
  prompt: "You look up tickets.",
  mcpServers: ["tickets"]
};
```